**Someone told me Claude Platform on AWS only works from Python and TypeScript. We have a polyglot monorepo. True?**

That's mistaken. Claude Platform on AWS, Anthropic-operated access to the Claude API through AWS, has SDK clients in eight languages:

- Python: `AnthropicAWS()`
- TypeScript: `new AnthropicAws()`
- Go: `anthropicaws.NewClient(ctx, anthropicaws.ClientConfig{})`
- C#: `new AnthropicAwsClient()`
- Java: `AnthropicOkHttpClient.builder().backend(AwsBackend.fromEnv()).build()`
- Ruby: `Anthropic::AWSClient.new`
- PHP: `new Anthropic\Aws\Client()`
- Rust: `anthropic::platforms::aws::Client::from_env()?`

The `ant` command-line tool reaches it too, with no client to construct. Once `AWS_REGION` and `ANTHROPIC_AWS_WORKSPACE_ID` are set, `ant` commands go to Claude Platform on AWS. The exception is `ant beta:worker`, which doesn't.